**Migration note: switching a back end from a client assertion to a client secret**

This note applies to a confidential client for signing in with Claude, a Beta Service in which endpoints, parameters, and behavior can change. A confidential client is an OAuth app with a back end, and it authenticates in one of two ways, both configured on the **Client authentication** tab in the Claude Console. The first is a client assertion (`private_key_jwt`), a short-lived JWT from an identity provider that proves a request to `auth.claude.com` comes from the app. The second is a client secret made in the Console.

**Get the secret.** Click **Create client secret** and follow the prompts. Have its storage on the back end ready first, because the value appears only once. Don't commit it to source code. The client ID needs no such care, since it is public and listed on the app's page.

**Change the request body.** The secret takes the place of both assertion fields. The diff shows only the authentication fields, with placeholder values:

```diff
- client_assertion_type: <assertion type>
- client_assertion: <signed JWT>
+ client_secret: <secret held by the back end>
```

If your OAuth library sends secrets with HTTP Basic authentication, change that setting. Basic authentication isn't supported, and `client_secret` has to travel in the body.

**Mind the assertions still in use.** While the back end keeps sending client assertions, their lifetime still matters. Anyone who intercepts one can use it until it expires. Keep the lifetime short and inside the issuer's maximum lifetime, which is 1 hour unless it was set otherwise.